At the end of her talk, Dr. Hollis wants to click a button in her Zoom App's side panel and have the caption on her video switch to "Q&A Time". The button cannot change the caption directly, because in the Zoom Apps SDK Layers API the sidebar app and the camera or immersive app are separate instances.

The Layers API reference in the partner-built Zoom plugin, in Anthropic's knowledge-work-plugins repository, links them with messages. The sidebar sends using `postMessage()`, and the camera instance listens for `onMessage`:

```javascript
// Sidebar instance → Camera instance (no connect() required)
zoomSdk.postMessage({ command: 'update-overlay', text: 'Q&A Time' });

// Camera instance listens
zoomSdk.addEventListener('onMessage', (eventInfo) => {
  if (eventInfo.command === 'update-overlay') {
    document.getElementById('overlay-text').textContent = eventInfo.text;
  }
});
```

No call to `connect()` is required for this app-to-app messaging in Layers, since `postMessage` works between instances of the same app.